Sofia keeps a spreadsheet of every library her company's Ruby product depends on, with a column for each one's license. An old row says "MIT" next to the `anthropic` gem, while a teammate who just added version 2.25.0 insists the entry should read "Apache."

The two entries describe different releases. The Anthropic SDK for Ruby, the gem that gives Ruby applications access to the Claude API, is licensed under the Apache License, Version 2.0. The project changed to it from the MIT License, and two things remain under MIT: versions released before the change, and third-party contributions merged before the change. Sofia records Apache 2.0 as the project's license and adds a note that pre-change releases and pre-change third-party contributions stay under the MIT License.